At a video game studio, a bug-triage assistant in Claude Enterprise reaches the issue tracker over an MCP tunnel deployed with Helm. A recent values change misbehaves, and the on-call engineer's habit is to return to last month's known-good revision. Last week, though, the team replaced the tunnel's connect token and the Owner revoked the old one.

That revision needs a look first. The connect token is the credential that the tunnel client reads at startup, and `tunnel.connectTokenSecret` in `values.yaml` names the Kubernetes Secret that holds it. After an Owner revokes the old token, don't roll back to a revision that names an old Secret: an install disconnects when its token is revoked. The engineer rules out any revision whose `tunnel.connectTokenSecret` carries the old name.

Argo CD and `kubectl apply` installs, including Kustomize, follow the Helm instructions wherever the tool has none of its own, so the rule covers them too.